Mechanics at a bicycle workshop keep manufacturer manuals as PDFs and their own repair notes as text documents. Both kinds are already stored on Claude Platform, and the developer has begun writing two code paths to attach them to a question.

One path is enough. The Files API, which stores a file and returns an ID for it, passes PDFs and text documents to a Messages API request in the same way: a content block with `type: "document"` and a `source` of type `"file"` that holds the `file_id`. In TypeScript, with `uploaded` as the result of `client.files.upload`:

```typescript
content: [
  { type: "text", text: "Which steps cover a bottom-bracket swap?" },
  {
    type: "document",
    source: { type: "file", file_id: uploaded.id },
  },
],
```

This works without a beta header on SDK 0.119.0 or later. A reference to an expired file makes the message fail.